**Authenticating with AWS credentials instead of an API key**

On Claude Platform on AWS, a curl call that registers a bucket through the beta Create External Storage endpoint (`POST /v1/organizations/external_storage`, beta header `efs-2026-10-01`) does not send `Authorization: Bearer $ANTHROPIC_API_KEY`. It supplies an AWS access key ID and secret, a session token and a workspace ID through these four arguments:

```bash
--aws-sigv4 "aws:amz:$AWS_REGION:aws-external-anthropic" \
--user "$AWS_ACCESS_KEY_ID:$AWS_SECRET_ACCESS_KEY" \
-H "x-amz-security-token: $AWS_SESSION_TOKEN" \
-H "anthropic-workspace-id: $ANTHROPIC_AWS_WORKSPACE_ID"
```

This authentication method is AWS SigV4, which the first line turns on.